# Decision guide: what can you rely on when users resume SSH sessions?

Claude Desktop 6.28899.6 or later on Amazon Bedrock lets users type `/resume` to continue a Claude Code session saved on a Linux or macOS SSH host. Resuming copies the conversation to the user's device. Use these questions to judge what each safeguard covers.

**Is there a switch for the feature?** No key is dedicated to `/resume`. Updating Claude Desktop gives it to users wherever its conditions are met, such as the device, host, and saved session all using Amazon Bedrock.

**Does the Amazon Bedrock check keep a session in its AWS account?** It doesn't. The check is only as trustworthy as the session file that it reads, and it can't distinguish accounts or regions. A session from an account with its own retention rules can continue in a different account.

**Does the conversation stay on Amazon Bedrock once copied?** Not necessarily. Other Claude Code sessions on the device, whether in Claude Desktop or a terminal, can read the copy under any provider or sign-in that they use. The copy also keeps following the host's file, so later terminal additions reach the device without a check.

**Does `allowedWorkspaceFolders` limit the conversation's contents?** The list governs the folder that the user picks. A terminal session isn't bound by it, so the conversation may carry file contents from other places on the host.

**Does Auto mode guard against a bad session file?** No. The resumed session opens in the mode that the new session would have had, apart from Bypass permissions, which becomes Accept edits. The first message may thus run in Auto mode on turns the user never read. Users can switch modes afterward.